**`/todos`, `/memory` and Vertex endpoints in Claude Code 1.0.94**

`/todos` is a Claude Code command that lists the current todo items, and it was added in version 1.0.94. The same release changed `/memory` so that it allows direct editing of all imported memory files. For users on Vertex, 1.0.94 also added support for global endpoints, limited to the models that support them.

```
/todos
/memory
```